**Trying a new review rule before merging it**

Suppose Claude Code's `/code-review` missed some bugs and you want a rule that closes the gap. Put the rule in `REVIEW.md` at the repository root, or have Claude propose one for you. A repository that lacks the file simply needs it created. Nothing has to be merged at this stage: rerunning the eval on your saved set of past pull requests is what tests the rule. That eval is built and run by the `/eval-builder` command, currently in public beta.